Ingrid manages operations for a small software consultancy and keeps a simple record of what each tool in use stores and for how long. Her developers want to adopt a team memory for their AI assistants, so she needs its entry filled in.

According to its listing in the Claude marketplace, the KoalaFix connector keeps three kinds of data. First, it keeps what users and their agents save. Second, when a team search finds nothing, it keeps the topic of that search, with secrets removed, for 14 days. Third, it keeps a record of which facts each person was shown for 90 days. Ingrid's entry therefore has one line for saved content and two lines with time limits: 14 days for the topics of empty team searches and 90 days for the facts shown to each person.